A freelance programmer built a cleanup tool for a plumbing company's customer messages. The bulk removal button has its permission, and now the owner wants a button that removes just one message at a time.

That second button maps to a different permission. According to the granular scopes reference in the Zoom plugin for Claude, found in the `anthropics/knowledge-work-plugins` repository, Zoom Contact Center separates these calls by one letter in the OAuth scope, the permission string an app requests:

```
contact_center:read:inbox_messages:admin
contact_center:delete:inbox_messages:admin
contact_center:delete:inbox_message:admin
```

The first line covers listing messages, either for the whole account or for one inbox. The plural `inbox_messages` delete scope belongs to "Delete inbox messages" and "Delete an inbox's messages". The singular `inbox_message` delete scope belongs to "Delete an inbox message". For the new button, the programmer adds the singular scope alongside the other two.